**Sign in with your Console account** is the Claude Code `/login` option that renews an expired Anthropic credential profile written by the keyless Console sign-in or by the Claude Platform CLI's `ant auth login`. On a machine that offers the keyless sign-in, run `/login`, choose the Anthropic Console account, and pick that option. Claude Code replaces the expired credential inside the profile. If your organization turned off sign-ins without an API key, switch to an API key instead.